A maintenance planner heard there is a briefer version of the morning report and scrolls through the reply looking for it, but finds only a path and a few lines.

That is the intended result. The short Operations page produced by the morning-plant-pulse skill in Anthropic's Claude for Manufacturing plugin is a file, never pasted into the reply. The reply names its path and gives its decisions, one line each, above the last line. A script renders it:

```
python3 -I <this skill's folder>/scripts/render_short.py --out pulse-output [--full-page-url <url>]
```

The script writes `operations-short-<site>-<day>.html`, a page that is separate from the Operations Command Center dashboard and never replaces it. Where code execution isn't available, there is no short page, and the reply says so in one line.